A tool call in Claude Code can satisfy every requirement and still run as an ordinary call, because the choice to start an MCP task (a long job run by the Model Context Protocol server itself) belongs to the server on each call. Outside the cloud, three kinds of server qualify at all: HTTP servers, stdio servers and claude.ai connectors. Each must support tasks, and its connection must use protocol revision 2026-07-28. These server requirements sit alongside separate ones for the session.